**To cost a Claude API task, I multiply input tokens by the input price and add output. Anything missing?**

Yes: prompt caching tokens bill at different rates. A response's `usage` carries five token counts, and each needs its own price:

- Uncached input, at the input price.
- 5-minute cache writes, at 1.25x the input price.
- 1-hour cache writes, at 2x the input price.
- Cache reads, at that model's cache-read price, which differs by model.
- Output, at the output price.

Compute those for every request the task made, then add the results to get cost per task. For aggregate figures, the Usage and Cost Analytics API reports them.